# Review: a formula request to Claude for M365 in Excel

A colleague drafted this request for the Claude pane in a large sales workbook:

```text
Add regional totals with array formulas. Put TODAY in every row of the
aging column. Use OFFSET and INDIRECT to pull figures from the other sheets.
```

Claude for M365 sends each step to Office and waits for it to finish. Lighter formulas, like a smaller used range, cut the time Office needs per step. Some formulas make Excel recalculate far more cells than others, and all three choices in the draft have a faster form.

**Array formulas for totals.** A regional total is a conditional sum. SUMIFS handles conditional sums, COUNTIFS handles conditional counts, and AVERAGEIFS handles conditional averages. All three calculate much faster than array formulas, so the request should name them.

**TODAY in every row.** The date belongs in a single cell. Ask Claude to enter TODAY once and have the other cells refer to that cell.

**OFFSET and INDIRECT.** These two functions recalculate at each recalculation. Direct cell references should take their place.

The revised request:

```text
Add regional totals with SUMIFS, and use COUNTIFS or AVERAGEIFS for the
counts and averages. Put TODAY in one cell and refer to it from the aging
column. Use direct cell references to the other sheets, with no OFFSET or
INDIRECT.
```

The draft also leaves out which sheet and range Claude should work on. Naming them gives Claude only what the task needs, so add them before sending.